**Results or an error: the content of a web search tool result (Claude Messages API)**

The content of a web search tool result in the Claude Messages API takes one of two forms, a list of results or an error. On the input side, the list is an array of `WebSearchResultBlockParam` and the error is a `WebSearchToolRequestErrorObject`; that union is called `WebSearchToolResultBlockParamContent`. The matching non-input union pairs an array of `WebSearchResultBlock` with a `WebSearchToolResultErrorObject`, and it goes by the name `WebSearchToolResultBlockContent`.